**Comparison: passing the identity provider's JWT as a file or as a string**

Two tokens are involved when the Anthropic SDK authenticates to the Claude API with Workload Identity Federation (WIF). One goes in: a JWT issued by your identity provider. One comes out: a short-lived Anthropic access token. You control how the first reaches the SDK.

| | `ANTHROPIC_IDENTITY_TOKEN_FILE` | `ANTHROPIC_IDENTITY_TOKEN` |
| --- | --- | --- |
| Holds | A filesystem path to the JWT | The JWT itself |
| Example | `/var/run/secrets/anthropic.com/token` | `eyJhbGciOiJSUzI1NiIs...` |
| Suits | Projected tokens that rotate on disk | Platforms that inject the token as an environment variable |

The file form keeps up with rotation because the SDK rereads the file for every exchange.

Either variable satisfies one of three conditions for the direct environment path, which needs no constructor arguments. The other two are the federation rule's ID and your organization's UUID, which the Claude Console shows on its Organization page:

```bash
export ANTHROPIC_FEDERATION_RULE_ID="fdrl_..."
export ANTHROPIC_ORGANIZATION_ID="<organization UUID>"
export ANTHROPIC_IDENTITY_TOKEN_FILE="/var/run/secrets/anthropic.com/token"
```

If any of the three is missing, the path stays inactive. `ANTHROPIC_WORKSPACE_ID` is read when present but plays no part in activation.

The outcome does not depend on which form you choose. `POST /v1/oauth/token` answers with an OAuth 2.0 token response as defined in RFC 6749 §5.1. Its `access_token` carries the prefix `sk-ant-oat01-...` and is sent as `Authorization: Bearer <token>`. Alongside it are `token_type`, fixed at `Bearer`, the integer `expires_in`, counted in seconds, and `scope`, the OAuth scope granted by the rule that matched.